One Model Context Protocol (MCP) resource template matches many resources, and those resources may or may not share a content type. When they all share one, the server can declare it once on the `ResourceTemplate`, with a value such as `application/octet-stream`. When the types differ, the declaration should be omitted, because it applies to all matching resources. Schema version 2026-07-28 names this optional field `mimeType`.